**Q: I tend to open Claude Code sessions by pasting in one enormous prompt, and later I hit "Prompt is too long". Does that first prompt survive the recovery?**

Claude Code 2.1.281 improved this case. The change applies to "Prompt is too long" recovery in sessions dominated by one very large first prompt, which describes your workflow. Previously that first prompt was left out of the summary produced during recovery. Starting with 2.1.281, the prompt is summarized on its own instead. What carries forward is a summary of your opening prompt rather than nothing from it.